The figure labeled **Your spend** on the Claude Console's User profiles page is the app owner's own cost for a profile's requests, before Anthropic applies any credits. In Claude Platform OAuth linked billing (beta), a request that the linked customer pays for adds nothing to it, although that request does add to **Requests** and **Tokens**. The customer's side of the bill isn't on the page: it displays neither what the customer paid nor the customer's rates.